**Surely my Admin API key works for fetching a federation issuer?**

It's an organization endpoint, so I planned to call `GET /v1/organizations/federation_issuers/{federation_issuer_id}` with our Admin API key. A colleague says that's wrong. Is it?

**Answer:** Your colleague is right. Admin API keys are not accepted by the Claude API's beta Get Federation Issuer endpoint, which retrieves a registered external OIDC identity provider by its ID. The call requires an OAuth access token carrying the `org:admin` scope. You can get one by running `ant auth login --scope org:admin` or through a workload identity federation rule.